**Network access for Claude Desktop on 3P with Claude Platform on AWS**

Claude Platform on AWS is the Claude API as operated by Anthropic and billed through an AWS account. When Claude Desktop on 3P uses it as the inference provider, the organization's firewall has to allow the inference provider hosts listed for Claude Platform on AWS. An organization that uses AWS PrivateLink has one more step: it turns on private DNS for the endpoint, and Claude Desktop then reaches that endpoint at the same address.